**Q: One response from the Claude Messages API contained both `read_file` and `wait`, with my deploy check still running as an async tool call. Send the file now, or after the wait?**

Send it now, and answer `wait` in the same message without holding it (holding means leaving the call unanswered for a while). One message answers every call of a response, so holding `wait` would delay the first result of `read_file`. The same applies when the other call is a server tool call or an MCP connector call with no result.

If your message has no late result, the recommended `content` for that immediate answer is `No news. The wait ended after 0 seconds.`

There's one more case for answering at once: no call is running. No result can arrive then, so holding serves no purpose.